Limiting Claude Tag to reading from Amplitude still exposes a lot: raw event export and the event streams of individual users both count as read access, which is why the Amplitude connector belongs only in channels whose members are permitted to view them. Writes and user deletion are a separate risk, because Amplitude offers no read-only keys and the same API key and secret key work on those endpoints. The safeguard against them is the `GET`-only restriction on the connector's credential.